**Q: I run networking for our company. We host an MCP server internally and people want to use it from Claude. What can I change on the firewall to make that work?**

Allowlist Anthropic's IP addresses in your firewall so that inbound connections from Claude can reach the server. When someone adds your remote MCP (Model Context Protocol) server as a custom connector, Claude connects from Anthropic's cloud infrastructure, so allowing your employees' own devices isn't what gets the connector working. Use the current ranges that Anthropic publishes as its IP addresses, and make sure the server is reachable on the standard HTTPS port, 443.

Enterprise plans have an alternative, the MCP tunnel, which avoids opening inbound ports. Tunnels aren't available to HIPAA-ready organizations.